# Decision Guide: Which Zoom OAuth Type Fits the App?

This guide follows the OAuth scopes reference in the Zoom plugin, a partner-built Claude plugin for Zoom integrations in the anthropics/knowledge-work-plugins repository. Scopes are the permissions that an app requests during OAuth authorization, and the available scopes differ by OAuth type.

**Does a user manage their own meetings through the app?** The reference recommends User OAuth, with a scope such as `meeting:write`.

**Is the app an admin dashboard that covers all users?** Admin OAuth is the recommended type, and `meeting:read:admin` is the example scope.

**Is it backend automation with no user login?** The recommendation is Server-to-Server (S2S) OAuth with a scope such as `meeting:write:admin`. S2S OAuth is meant for backend integrations. Its scopes are admin-level and end in `:admin`, and they reach all users in the account without a user logging in or giving consent.

**Is it a bot that creates meetings for users?** That case also goes to Server-to-Server OAuth, again with `meeting:write:admin` as the example.

| Use case | OAuth type | Example scope |
|---|---|---|
| User manages own meetings | User OAuth | `meeting:write` |
| Admin dashboard for all users | Admin OAuth | `meeting:read:admin` |
| Backend automation, no user login | Server-to-Server | `meeting:write:admin` |
| Bot creating meetings for users | Server-to-Server | `meeting:write:admin` |

The reference also sets three best practices for the scopes themselves. An app should request the minimum scopes, meaning only what it needs. It should explain to users why each scope is needed. It should also handle denied scopes with a graceful fallback.